**Keeping tokens out of transcripts and cookies on their origin**

Two leaks are stopped by default in a Claude Code session that uses auto mode. One is a live token or credential being printed where it would persist, namely in a file or in the transcript. The other is a browser action, taken through Claude in Chrome, that could carry credentials, cookies, or page content off-origin. Both belong to the default block list of the auto mode classifier, the model that evaluates actions in place of asking you.